**Q: If the sandbox gets replaced halfway through a tool call, does the call resume where it stopped? I'm asking about self-hosted Claude Managed Agents on Docker Compose.**

It doesn't resume. On Docker Compose and Kubernetes, a sandbox stops after about 1 hour and the turn moves to a new sandbox. The interrupted tool call then has one of two outcomes. It runs again from the start in the new sandbox, or, if your client had approved the call, it returns an error.

A rerun doesn't begin with a clean directory. Files in `/workspace` are kept, including any that the interrupted call left, so the second run can meet the first run's partial output. Avoid commands that cause harm if they run twice.